An advocate drafting a brief has a thesis she believes in, a handful of judgment numbers copied from an old memo, and no clear picture of how courts currently rule on the point. She wants to know what supports her, what cuts against her, and whether those numbers are right.

In the Lawtern plugin for Claude, the `orzecznictwo` skill (the word means case law) is built for this research. It covers Polish courts, the Court of Justice of the EU (TSUE in Polish) and the European Court of Human Rights (ETPCz). The listing names five kinds of work: gathering material for pleadings, describing the state of case law, setting out arguments for and against a thesis, summarizing a judgment, and checking case reference numbers. Per the listing, Lawtern's answers are informational and do not constitute legal advice.